**Q: What goes in `{bundle_id}` when updating a Claude Tag Bundle? The Bundle's name?**

Put the Bundle's identifier there, not its name. In the Claude API's beta Update Bundle endpoint, `POST /v1/organizations/claude_tag/bundles/{bundle_id}`, the `bundle_id` path parameter is a string that starts with `capp_`. A value without the `capp_` prefix is not a Bundle identifier.

The name is a separate thing: it lives in `display_name`, it can be changed through this same endpoint, and another Bundle can share it. A Bundle is a named set of access (connectors, Plugins, repositories, credentials, and domains) that Claude can use in a Slack channel or workspace, and `bundle_id` tells the endpoint which one to change.